Would a different host give matching answers to matching requests? A team that sees Claude's output vary between identical API calls on Anthropic's own service might consider a third-party cloud provider as the fix. The change would not guarantee repeatable output, since the same variation can occur there too, even when temperature (the randomness parameter for text generation) is 0. A team starting on a cloud provider and moving to Anthropic's service faces the same situation. This variation between identical calls is called non-determinism.